Thinking blocks, the blocks that hold the model's thinking, are tied to an account when Claude Haiku 5.5 (`claude-haiku-5-5`) produces them. Each one works only in the account that produced it or in an account linked to that one. An application that saves Claude Haiku 5.5 thinking blocks and later uses them from an unrelated, unlinked account finds that they do not work there.